**Q: My MCP server exposes a JSON file as a resource. How do I upload it to Claude as a file in Python, rather than pasting it into the message?**

Read the resource from your Model Context Protocol (MCP) client session, convert it with `mcp_resource_to_file`, and hand the result to `client.files.upload`. The helper lives in `anthropic.lib.tools.mcp` in the Anthropic Python SDK, and the MCP helpers need `pip install anthropic[mcp]` on Python 3.10 or later.

```py
from anthropic.lib.tools.mcp import mcp_resource_to_file

resource = await mcp_client.read_resource(uri="file:///path/to/data.json")
uploaded = await client.files.upload(file=mcp_resource_to_file(resource))
```

Here `client` is an `AsyncAnthropic` instance and `mcp_client` is an initialized MCP `ClientSession`. If the value cannot be converted to a format the Claude API supports, such as a resource with an unsupported MIME type, the conversion raises `UnsupportedMCPValueError`.